A pipeline that grants teams their tools might run twice and attach the same Claude Tag Bundle, a named set of access for Claude, to the same Slack channel or workspace a second time. In the beta Claude Tag API for Claude Enterprise organizations, that repeat request hands back the attachment that is already in place, which is the existing Bundle target.